**Required methods can change between Zoom Windows SDK versions**

The set of methods that an app must implement may differ from one Zoom Windows SDK version to another. The Windows build-errors guide of the Zoom plugin, in Anthropic's knowledge-work-plugins repository, therefore warns developers to always check the headers of their own SDK version. A quick way to find the pure virtual methods, which the headers mark with `= 0`, is to search the interface header with `grep`:

```bash
grep "= 0" SDK/x64/h/meeting_service_interface.h
```